A successful recipe parse rate of about 97%+ across the pipeline, 90% of code written with Claude Code, and a working prototype within days of first integrating Claude are the figures Anthropic reports for one customer building cooking hardware. That customer is Gambit Robotics, whose AI kitchen device guides home cooks through recipes in real time. The numbers appear in the case study "Gambit Robotics builds a real-time sous-chef with Claude."